**When the whole document will not fit**

An oversized document is a common obstacle when asking Claude to describe how one chunk fits into the whole, because the full text may exceed the context window. A smaller selection can stand in for it. The opening chunks are worth including since summaries and abstracts are often found there, and the chunks directly preceding the target complete the set. With this reduced context, contextual retrieval still works in a retrieval-augmented generation (RAG) pipeline.